When a call to Claude Sonnet 5.5 fails with a 400 error, one thing to check is whether the request sets `temperature`, `top_p` or `top_k`. Each of these triggers that error on Claude Sonnet 5.5. If a shared helper adds one of them to every Claude API request, the helper has to skip it for `claude-sonnet-5-5`.